**Shutdown confirmation not written to team-lead's inbox**

```text
The confirmation could not be written to team-lead's inbox.
```

This Claude Code agent team message concerns a shutdown approval. The approval itself took effect, so the teammate exits. What failed is the write to the lead's mailbox file that would have confirmed the shutdown, which means the confirmation is the only thing missing.